A chart posted in Slack may show the data one way while a teammate wants to see it sliced another way. That teammate can ask for the new view directly, even if someone else made the first request. With Claude Tag, a different cut of the same data is open to anyone in the thread where the chart appeared.